Can a subagent that duplicates its coordinator split its task again and pass pieces down? In Claude Managed Agents (beta) it cannot. The duplicate has the same model, the same system prompt and the same tools as the coordinating agent, and it works in its own thread (a separate context with its own conversation history), but further delegation is not available to it. This describes any copy created through the roster entry `{"type": "self"}` in an agent's `multiagent` block.